Yuki's sync script fetches the first batch of her company's project label names, retired ones included, without trouble. The second batch fails with `400`. Her code adds the option for retired labels only to the first request.

That mismatch is the cause. To page through List Project Tag Keys in the Claude Admin API, a client passes the previous response's `next_page` cursor as the `page` query parameter, a string of at most 1024 characters. The request must use the same `include_archived` value as the request that produced the cursor, or it returns `400`. Yuki repeats the value, with the cursor stored in `NEXT_PAGE`:

```bash
curl -G https://api.anthropic.com/v1/organizations/apps/project_tag_keys \
    --data-urlencode "include_archived=true" \
    --data-urlencode "page=$NEXT_PAGE" \
    -H 'anthropic-version: 2026-10-21' \
    -H 'anthropic-beta: ce-project-tags-2026-10-09' \
    -H "Authorization: Bearer $ANTHROPIC_API_KEY"
```

The Admin API for project tags is in beta for eligible Claude Enterprise organizations.